# Decision Guide: Classifying a Model Name Under `model-check`

The Claude Cookbooks `model-check` command, found in the anthropics/claude-cookbooks repository, tells Claude how to judge the Claude model names in a pull request's changed files. The questions below sort a single model reference according to its rules.

**Is the name on the current public models list?** The command gives that list as `claude-opus-5-5`, `claude-sonnet-5-5`, `claude-fable-5-1` and `claude-haiku-4-5`. It also has Claude fetch the models overview page, and if that page differs from these four IDs, the fetched page is the one to believe.

**Is it an internal or otherwise non-public name?** Claude flags it.

**Is it an older model?** Claude must then decide between two categories and say which applies. A *superseded* model is one that continues to be served although its family has a newer member. A *retired or deprecated* model is one that appears with the status Retired or Deprecated on the model-deprecations page.

**Is the category unclear?** The command names a page to consult when Claude is unsure which bucket a model belongs in:

```
https://platform.claude.com/docs/en/about-claude/model-deprecations.md
```

**What form should a suggested model name take?** Claude proposes the non-dated alias and never a dated ID, meaning one that ends in a date stamp. The command illustrates each form with one example:

```
claude-sonnet-5-5            # non-dated alias: the form to suggest
claude-sonnet-4-5-20250929   # dated ID: never to be suggested
```